**I want Claude to view our CRM but never modify records. Is picking a Claude Tag credential with `read_only: true` the way to get that?**

That flag won't give you that guarantee. In the Claude Tag API (beta, Claude Enterprise organizations only), `read_only` on a Bundle credential describes what the API can change about the credential itself: when it is `true`, updates and deletes through the API return `400` with `credential_read_only`, and people manage the credential in claude.ai. The flag says nothing about what Claude can do while using the credential.

To restrict Claude's access to the CRM, limit the secret's permissions at the CRM service. A credential added through the API applies to matching requests of any HTTP method, and path prefixes don't replace the service's own permissions.